**Missing the "couldn't be loaded" sentence despite a loading failure**

A comment failed to load, yet the prompt for clearing omits the usual sentence about that and warns that any saved comment will be deleted with no way to undo the clear. Look for a note saying that the attestation is not in effect because the control's check passes. On an automatic control with an Accepted risk or Failed attestation, the Security posture page in claude.ai shows this confirmation whichever refusal message came earlier. For an accepted risk, the word used is "reason."